A tenant administrator at an aerospace supplier has a GCC High tenant and asks whether an app created in the ordinary commercial portal will work for the Claude Office add-in. It won't, because apps don't replicate across Microsoft national clouds. The claude-for-msft-365-install plugin says that the registration steps are the same, with a different portal and different endpoints.

GCC High and DoD tenants register their Entra app at `portal.azure.us` (US Gov), and 21Vianet tenants at `portal.azure.cn`. The add-in manifest then names the cloud, with `us-gov-dod` or `china` as the other values:

```
graph_cloud=us-gov-high
```

The two redirect URIs stay as they are: `brk-multihub://pivot.claude.ai` and `https://pivot.claude.ai/msal-redirect.html`. They don't change because the add-in is served from the same domain in every cloud.